Extended thinking is the name Claude Platform gives to the manual `budget_tokens` mode, and it is a feature of earlier Claude models. For Claude Sonnet 5, the listed thinking mode is a different one, called adaptive thinking. Under adaptive thinking the model decides how much to think, and the developer steers it through effort. The two terms are therefore not interchangeable when describing Claude Sonnet 5.